It is late, and an analyst has a finished draft telling bidders how to submit final offers for a client's business. One paragraph makes a commitment about an exclusivity period. He is tempted to send it tonight and asks who else needs to see it first.

The process-letter skill, from the Investment Banking plugin in Anthropic's anthropics/financial-services repository, names two parties. It says to coordinate with legal on any representations or commitments in the letter, which covers his exclusivity paragraph. It also says the client should review and approve the letter before it is sent, because the client may want to adjust tone or terms. The skill's output supports that second step: alongside the formatted Word document (.docx), it calls for a track changes version for client review. The analyst should hold the draft until both are done.